**The three "most critical documents" of the Zoom video-sdk/web skill**

The Zoom plugin's video-sdk/web skill names three "most critical documents" for the Zoom Video SDK for Web. The SDK Architecture Pattern comes first as the master document. Common Issues is second and covers `getMediaStream()` returning undefined, video not displaying, and the deprecated `renderVideo()`. Third is the Singleton Hierarchy, a 4-level navigation map that shows how to reach every feature.